# Questions about investigating failed API requests in Claude Code telemetry

**Where do failed requests show up?**
Look at the `api_error` events. Like Claude Code's other events, they are sent through OpenTelemetry logs/events, which requires `OTEL_LOGS_EXPORTER` to be configured, for example:

```bash
export CLAUDE_CODE_ENABLE_TELEMETRY=1
export OTEL_LOGS_EXPORTER=console
```

**A timed-out request has no `request_id`. What identifies it?**
The server assigns `request_id`, and Claude Code takes it from a response header, so a timeout may never produce one. `client_request_id` fills that gap. It is a UUID made on the client, sent as the `x-client-request-id` request header, and recorded on `api_request` and `api_error` events to pair a request with its response.

**Why is `client_request_id` sometimes missing?**
It exists on first-party API connections. It is left off on third-party provider backends, on some background requests, and on retries that go through the non-streaming fallback.

**Does `request_id` work on Amazon Bedrock?**
Yes, with Claude Code v2.1.282 or later. Bedrock responses have no `request-id` header, so the value comes from `x-amzn-requestid`. When `request-id` is present, that header supplies the ID, which looks like `req_011...`.

**Which events carry `request_id`?**
Seven do, provided the response included one of the two headers: `api_request`, `api_error`, `api_refusal`, `assistant_response`, `api_response_body`, `tool_result` and `tool_decision`.

**A request was retried. Which ID is on the trace span?**
When Claude Code's optional distributed tracing is in use, the `llm_request` span has the `client_request_id` of the last attempt. The exception is a cancelled request, where that guarantee doesn't apply.